**Handover memo: running our EFS storage automation**

You are taking over the tool that registers Amazon S3 buckets for customer-owned storage and attaches them to workspaces. The feature is part of Enterprise Frontier Safeguards (EFS), which is in beta, and it keeps a workspace's Sealed Safety Data in our cloud account. The tool calls the Admin API with the Anthropic Rust SDK.

**Build.** The dependency was added with `cargo add anthropic --features admin`. That feature turns on the SDK's Admin API methods.

**Identity.** Run the tool with an access token that has the `org:admin` scope. The account that owns the token must have the admin role, and every request needs such a token.

**Headers.** The SDK supplies the credential and `anthropic-version`. For External Storage requests, which deal with Anthropic's record of a bucket, it also supplies `anthropic-beta: efs-2026-10-01`. Workspace requests that set `inference_data_privacy` are the exception, so our attach and detach code passes `efs-2026-10-01` to the SDK itself. Leave that in.

**Names.** A `bucket_name` has 3 to 63 characters drawn from lowercase letters, digits and hyphens. It contains no dots, begins and ends with a letter or digit, and is globally unique. When the Claude Console's setup file creates the bucket, never pick the name of one we already own.

**Refusals about the organization.** An organization that can send these requests may still lack Anthropic's approval for customer-owned storage, and the response then directs it to the Anthropic account team. The error code `organization_not_eligible` means that the feature isn't available to the organization.